Power users, in Anthropic's Enterprise AI Transformation Guide, are an organization's AI champions. The guide says that they deserve deep technical training and lists three areas for it to cover: advanced features, prompt engineering nuances, and sophisticated troubleshooting. They are one of the audiences that the guide offers as examples of groups needing different learning journeys, alongside executives and managers.